`tls.crt` and `tls.key` are the server certificate and key for the "Your own server certificate" option of a Claude Enterprise MCP tunnel. Issue them directly from a self-signed root certificate authority (CA) that you create in your certificate system and save as `ca.crt`. The certificate names either the wildcard `*.<your-tunnel-domain>` or each route's hostname, such as `docs.abc123.tunnel.anthropic.com`. Take the domain from the tunnel's page.